**Q: I'm thinking of trying the Token Weather mod for Claude Code, but before I bother, what would I actually see on screen?**

You get one line above the prompt, refreshed after each turn. It holds a weather icon and word for how full the context window is, the percentage used, the tokens used out of the window, a chart of the last 12 turns drawn with block characters, and how much the last turn added. The Token Weather README gives this example:

```text
 ☂  Showers  67% of context  134.4k / 200k   last turns ▁▂█  ▲ +98.3k last turn
```

Here 134.4k tokens of a 200k window are in use, and the most recent turn added 98.3k of them.